A fitness-coaching app sits behind a gateway that admits callers by token, while the Claude API behind it needs the app's key. Older SDKs sent both automatically. In the Python v2 and TypeScript v1 SDKs for API version `2026-10-21`, a client holds one credential, and passing two is an error.

The arrangement can continue if the token is the client's credential and the key is set as a default header. In Python:

```python
client = Anthropic(auth_token=token, default_headers={"X-Api-Key": key})
```

In TypeScript:

```typescript
const client = new Anthropic({
  authToken,
  defaultHeaders: { "X-Api-Key": apiKey }
});
```

The token goes out in `Authorization` and the key in `X-Api-Key`, a header the Claude API still accepts. The gateway must remove its `Authorization` header before forwarding the request, because the Claude API expects one credential for each request.